The computer use tool lets Claude act on a desktop, but tool selection is one of its limitations. On any model that supports it, including Claude Opus 5, Claude might err or hallucinate when choosing tools, or take unexpected actions to solve a problem. Reliability might also drop when the task involves niche applications or several applications at once. Complex tasks therefore need carefully written prompts.